**Where the proxy keys are read from**

`egressProxyUrl` and `egressProxyPacUrl` pin a proxy address or a PAC (proxy auto-configuration) script for Claude Desktop on 3P, version 1.44121.1 or later. The app reads them from three places only: an MDM profile, registry policy, or a local configuration file. If either key appears in a bootstrap server's response, the app ignores it.